**`EngineInterface['telemetry']` and the check on `engine.create`**

`EngineInterface['telemetry']` is the type that the value returned by the `engine.create` hook of Claude Code's `telemetry` mod is checked against. A mod is a plugin whose behaviour lives in a hooks module, and one that adds a noun (a member of `$`) is checked this way against that noun's entry on `EngineInterface`. The mod's own hooks import the noun's types from its types folder:

```ts
import type { Telemetry } from '../types'
```

Because of the check, the implementation cannot drift from what callers of the noun read.